**One developer, three plans: a timeline of Claude API credits**

Priya builds a scheduling agent on the Claude API. Her Claude subscription includes monthly API credits, which land in the Claude Console organization she linked to it. This timeline follows those credits and her organization's usage tier as her plan changes.

**On Max.** She receives $100 USD per billing cycle. Linking to an eligible Max, Ultra, or Team plan moved her organization up to at least the Start tier. Claiming does nothing else to the tier, and spending these credits doesn't count toward a higher one.

**Moving to Ultra mid-cycle.** A prorated amount of API credits arrives right away, and $200 USD follows each billing cycle. Had she subscribed through Google Play, the $200 USD credit would have come later, by her next renewal at the latest. Her guaranteed tier is still Start, because the Build tier floor applies only when monthly credits are over $200 USD, and Ultra's amount is exactly $200 USD.

**Moving to Team.** Priya brings on colleagues and upgrades from Ultra to a Team plan. The link between her Console organization and the Ultra plan ends. The team's credits aren't claimable at once: a Team owner (Primary Owner or Owner) can claim them only after the Team plan has been active for 7 days.

**After the claim.** With three Standard seats at $20 USD and two Premium seats at $100 USD, the pooled credit is $260 USD a month. Because that exceeds $200 USD, the linked organization moves up to at least the Build tier.